**Q: So the 0-click category in the Claude Security plugin's Early Reachability Audit is mostly for telling apart the paths in network daemons?**

It's the other way around. The audit's interaction boundary covers code that runs on receipt of attacker-controlled input with no action by the victim, which is what 0-click means. For a network daemon every remote path is 0-click, so the boundary does not tell those paths apart.

Where it does differentiate is client and agent software. There, message receipt, auto-decoded media, previews and background sync run parsers without the victim opening anything, and those paths are early against the interaction boundary.